**Claude said "the tests are running" and made no tool call at all, not even `wait`. Did something break?**

Nothing broke. With async tools on the Messages API, ending the turn while a background call runs is normal, and it doesn't end the work. Store the response, wait for a call to finish, then send its final `tool_result` in a new request. Anthropic's Python loop, written for `claude-opus-5-6`, does this:

```python
MAX_IDLE_SECONDS = 1800

if not calls:
    add_response(response.content)                  # store the assistant message
    late_results = take_finished(MAX_IDLE_SECONDS)  # wait for a running call
    if not late_results:
        return
    add_results(late_results)                       # put results in a user message
    continue
```

The three helpers are the program's own functions. The loop exits only when no result arrives. Choose an idle limit longer than your slowest tool takes; 1800 seconds is the example's value.